`activity_types[]` is the filter parameter that narrows the Compliance API Activity Feed to chosen activity types. Setting it to `anthropic_access` returns Access Transparency events, which record human views of covered content by Anthropic personnel. This curl request authenticates with a Compliance Access Key in the `x-api-key` header and sets `limit` to 50:

```bash
curl --fail-with-body -sS -G \
  "https://api.anthropic.com/v1/compliance/activities" \
  --data-urlencode "activity_types[]=anthropic_access" \
  --data-urlencode "limit=50" \
  -H "x-api-key: $ANTHROPIC_COMPLIANCE_ACCESS_KEY" \
  -H "anthropic-version: 2026-10-21"
```